A recruiting platform's assistant sees mixed traffic. Some users ask about one candidate, while others want a hundred applications screened. The developer cannot tell whether having Claude drive the tools from scripts would lower the bill overall.

Programmatic tool calling on the Claude API lets Claude call tools from code in a code execution container, with tool version `code_execution_20260120` or later. It is a trade: a small fixed overhead for starting the container and generating the script, in exchange for large savings on tool-result tokens and model round trips. Workload shape decides whether the trade pays.

A measurement settles the question. The developer takes a representative sample of traffic and runs it with and without `allowed_callers`, the tool field where listing a code execution version enables calls from code. Comparing billed input tokens across the two runs should come before any broad rollout.